Re-enabling a disabled Claude Compliance API key happens in one of three places, depending on the key:

- Compliance Access Key: the API settings page in claude.ai, found as **API** under **Organization settings**.
- Console Admin API key: the Admin keys page in the Claude Console, at `platform.claude.com/keys/admin-keys`.
- A key that works across all organizations, when the parent organization is enrolled in Centralized Management: the API keys page of admin.claude.com, where a parent organization owner re-enables it.

These steps work only for disabled keys, not deleted ones.